**Our agent had been reasoning through a problem for several turns when a request was refused. If it moves to a second Claude model, does that model pick up the reasoning where the first left off?**

Usually it can't. When a safety classifier declines a Claude API request (`stop_reason: "refusal"`) and the request falls back to another model, that fallback model generally can't read the first model's thinking, which is the reasoning the first model produced earlier.

Design the handoff on the assumption that the earlier reasoning doesn't carry over. The answer comes from the fallback model, which might also be less capable than the first, so both points can affect the result in a long multistep task.